A Create Workspace request in the Claude API can name an External Key (a customer-managed encryption key configuration) through `external_key_id`. If that key does not pass Anthropic's validation, `POST /v1/organizations/workspaces` refuses the request with status 400. The message states why when a reason exists, though it may not always contain one. The value found in `error.details.error_code` for this refusal is `external_key_validation_failed`.